Two developers on a library-catalog assistant disagree about file formats. One generates configuration as JSON from a script, and the other prefers writing long text in Markdown.

`ant apply` (`ant` CLI 1.30.0 or later) lets both have their way. Every Claude API resource other than a skill can be written as YAML, JSON, or Markdown. A skill is always a directory with a `SKILL.md`.

In Markdown, the frontmatter is the request body, and the prose lands in the text field of that kind:

- Agent: `system`
- Environment: `description`
- Memory store: `description`
- Deployment: the first message

A memory store written as `memory_stores/catalog-notes.md` shows the pattern:

```markdown
---
name: Catalog notes
---

Cataloging decisions recorded between runs.
```

The sentence becomes the store's `description`. Vaults have no text field, so a vault Markdown file with prose is refused.